**Group by** controls how the figures are broken down on the **Analytics** page in the Claude for Government tenant admin portal, a page that is in beta. Its choices are **Organization**, **Product**, and **Model**. When the date range is up to 31 days long, more becomes available: the tenant administrator can group by **Member**, combine groupings, and set **Each row covers** to **Per day**.